More than 10 minutes is the threshold to remember when deciding how long a proxy tolerates a quiet connection during a file upload to self-hosted Claude Managed Agents. A value of 15 minutes satisfies the rule, while 5 minutes or 10 minutes doesn't. The setting is the idle timeout, and the rule covers `POST /v1/files`, which clients call to upload files with the Files API (in preview on self-hosted servers). It is one of four proxy requirements for large, slow uploads, alongside 500 MB bodies, 50-minute requests and no buffering.